The example `managed-settings.json` in the Claude Code ROI guide has two blocks. `telemetry` turns collection on, sets an `endpoint` for the organization's OpenTelemetry (OTel) collector on port 4317 (the URL is a placeholder), and passes a bearer token header. `exporters` sets both `metrics` and `logs` to `"otlp"`.

```json
{
  "telemetry": {
    "enabled": true,
    "endpoint": "https://your-otel-collector.company.com:4317",
    "headers": {
      "Authorization": "Bearer ${OTEL_TOKEN}"
    }
  },
  "exporters": {
    "metrics": "otlp",
    "logs": "otlp"
  }
}
```